A body of text of around 700k words would fit within 1M tokens on Claude models that predate Claude Opus 4.7, where 1M tokens holds about 750k words and 200k tokens holds roughly 150k words. The same text exceeds 1M tokens under newer counting, where that amount holds roughly 555k words or 2.5M Unicode characters. The difference comes from the current tokenizer, which arrived with Claude Opus 4.7.